**Q: I just started helping maintain an MCP SDK. Should I hold off on building a new protocol feature until the spec is frozen or released?**

Start earlier than that. Model Context Protocol SDK maintainers should begin implementation as soon as a SEP, the proposal behind the feature, is accepted.

If you find the specification ambiguous while you implement it, report the ambiguity to the SEP's author and sponsor while fixes can still be merged. The freezes narrow that opportunity. From soft freeze, 2.5 months before release, only bug fixes, polish, and clarifications within the frozen scope can be merged. From hard freeze, 1 month before release, the MCP specification changes only for critical fixes.